**Collecting 2,300 stored files page by page**

A workspace with 2,300 uploads can't be listed in one Claude Files API call, because a response holds 1,000 files at most and only 20 when the size isn't set. Setting `limit` to 1,000 reduces the job to three requests. Each response supplies a cursor for what comes after it, and the next request hands that cursor back. The names differ between the two sides: the cursor is read from `next_page` in the response and sent in the `page` parameter.